Check your Amplitude sign-in address before connecting Amplitude to Claude Tag. An address of `app.eu.amplitude.com` means EU hosting, and because the sign-in option reaches only the US MCP server, such organizations use the API key route. Teams that want Claude held to read requests take that same route. An organization on `app.amplitude.com` that wants Claude to create charts or update dashboards, and not just query data, should pick Amplitude sign-in, shown as **Sign in to Amplitude as Claude**.